**Keyword matching seems good enough for picking RAG chunks to use with Claude. Why bother with anything else?**

Keyword-based search looks for exact word matches, and a matching word doesn't guarantee a matching meaning. Take the question "How many bugs did engineers fix this year?" A medical chunk might use the word "bug" for something unrelated to software, and it would still count as a keyword match.

That's why the most common approach for finding relevant chunks in a RAG (retrieval-augmented generation) pipeline is semantic search. Rather than comparing literal words, semantic search uses text embeddings, which are numerical representations of meaning, to understand the meaning and context of both the user's question and each chunk of text.